Priya runs a small education startup and is about to launch a homework helper where middle schoolers type questions and get answers generated through Anthropic's API. Before launch she wants to know whether Anthropic expects anything extra from a product that children will use themselves.

It does. Anthropic publishes guidelines for organizations serving minors, and they cover any organization that gives minors the ability to interact directly with a product incorporating Anthropic's API(s). Priya's helper qualifies, because the students are the ones chatting. She should put safeguards in place in three areas. The first is additional technical measures, meaning safety features suited to her product. The second is regulatory compliance with applicable child safety and data privacy rules. The third is the disclosure requirement, under which her users must be told that they are talking to an AI system and not a human.